The output location in a Claude Cowork prompt determines where a draft such as variance commentary ends up. If the prompt names a specific file, Cowork edits that file. If no specific file is named, Cowork creates the draft in the working folder, the folder on the user's machine that it reads from and writes to, and the user can audit it there.